**Working agent, weak answers**

An agent built with the Python Claude Agent SDK can run without errors and still give poor results. At that point anthropics/agent-sdk-workshop treats the task as prompt engineering. Compare "When given a ticket, first look up the customer, then search the KB, then draft a response", which the agent can act on, with the overly vague "Be helpful". The place to make that kind of change is the system prompt.